Henrik manages a team of surveyors. He has finished describing what one of them did well this year, but she will want to know two more things: how to get better, and whether her pay or level will change.

The last two parts of the manager review template in the `performance-review` skill, from Anthropic's human-resources plugin, address these questions. The Development Plan is a table that records each skill, its current level, a target level and the actions for getting there:

```markdown
### Development Plan
| Skill | Current | Target | Actions |
|---|---|---|---|
| [Skill] | [Level] | [Level] | [How to get there] |
```

The Compensation Recommendation follows it. Henrik chooses among promotion, equity refresh, adjustment or no change, and the template asks him to give a justification for the choice. He gets the template by running `/performance-review manager` with the surveyor's name.